**Q: I've always routed every resource fetch through the MCP server. One resource has an ordinary web address, though. Must my client still go through the server for it?**

Not necessarily. The Model Context Protocol (MCP) 2026-07-28 specification offers an alternative: if the scheme of the resource's `uri` is `https://`, a client may fetch the resource directly from the web. The usual route is a `resources/read` request, which asks the server for a resource's contents.

Check the scheme before taking the direct route, because the allowance is stated for `https://` URIs. For a resource such as `file:///project/src/main.rs`, send `resources/read` to the server. Direct fetching is also a choice and not an obligation, since the specification says clients may do it.